**Reusing `CLAUDE_CODE_PROJECT_DIR_NAME` across launches**

`CLAUDE_CODE_PROJECT_DIR_NAME` (Claude Code v2.1.234 or later) names the directory that holds session transcripts and auto memory, and it should carry the same value every time you start Claude Code with a given `CLAUDE_CONFIG_DIR`. Omit it, and Claude Code goes back to reading and writing the directory whose name is derived from the working directory path. In the session picker, `Ctrl+A` lists the interactive sessions stored under your chosen name. A session stored under either name can be resumed by ID:

```bash
claude --resume <session-id>
```